**Questions and Answers on the Zoom Plugin's SDK Upgrade Workflow**

*Where does this workflow live, and what is it for?*
It is the file `skills/general/references/sdk-upgrade-workflow.md` inside the partner-built Zoom plugin of the anthropics/knowledge-work-plugins repository on GitHub. Its full title is "SDK Upgrade Workflow (Changelog + RSS)", and it describes a reusable way to bring a customer's Zoom SDK integration from an older version up to the latest while keeping regression risk low.

*A customer uses Meeting SDK on both the web and iOS. Can their releases be collected together?*
They cannot. The workflow calls each exact product-and-platform combination a lane, and its first step is to confirm the lane before any releases are gathered. Lanes must not be mixed, and Meeting SDK Web and Meeting SDK iOS are the workflow's own example of two lanes that have to be treated separately.

*How does it handle a call that has been renamed or deprecated?*
Such calls are wrapped behind adapters. This is one of the workflow's compatibility guards.

*What about changed payloads or changed behavior?*
For payload changes, the workflow keeps temporary compatibility mappings. For behavior toggles, it adds feature flags when they are needed.

*What is handed over at the end?*
The final upgrade package contains an upgrade matrix laid out step by step and a list of code and configuration changes for each hop, a hop being one stage of the upgrade. It also includes a deprecated-to-replacement map, notes on risks and rollback, and a checklist for the final target state.